**When a request through an MCP tunnel fails**

Suppose a Managed Agent session or a Messages API request cannot reach an MCP (Model Context Protocol) server at `https://<route>.<your-tunnel-domain>/<path>` after a Helm chart install on Kubernetes. The first thing to check is the pod logs of the `mcp-proxy` and `cloudflared` containers in the `mcp-tunnel` Deployment. For diagnosing a connectivity issue, a TLS issue, or a routing issue, the resource to consult is Anthropic's Troubleshooting guide for MCP tunnels, which covers those three categories. The tunnel feature is a Claude Platform research preview.